Farah, an IT lead at a retail chain, wants to confirm that employees starting a company login to Claude are sent to the right identity provider. Her chart has many starts with no provider shown, which looks like a routing fault.

The Claude Compliance API explains those gaps. In the feed at `GET /v1/compliance/activities`, `sso_login_initiated` records a user starting a single sign-on flow, and its `idp_connection_id` identifies the identity provider connection the user was sent to.

```
GET /v1/compliance/activities?activity_types[]=sso_login_initiated
```

The value is `null` or absent when the user was not sent to a single connection, for example when they choose one on the next page. Activities recorded before the field was introduced lack it too. A blank in Farah's chart can come from either situation and does not by itself indicate misrouting.